Soil readings for a greenhouse grower sit in the farm's own database. The developer's first version asks Claude to print "CHECK bed 4" in its reply, scrapes that line, and pastes the reading into the next prompt.

Custom tools in the Claude Messages API replace the scraping with a three-step exchange. First, define the tool in the request's `tools` parameter, here in the Python SDK:

```python
tools = [{
    "name": "get_soil_moisture",
    "description": "Get the latest soil moisture reading for one greenhouse bed",
    "input_schema": {
        "type": "object",
        "properties": {"bed": {"type": "string", "description": "The bed number"}},
        "required": ["bed"],
    },
}]
```

Second, read Claude's response. A call appears there as a `tool_use` block with an `id`, the tool's `name`, and its `input`. Third, run the database query in the farm's code and send the reading back as a `tool_result` block in the next request. Custom tools are available on every Claude model.